**Briefing: questions and answers on the Flexpa connector for Claude**

*What is it for?*
The Flexpa connector, listed in the Claude marketplace, is meant for people reviewing their own health records. Users put questions about their care to it in plain language.

*Where does the data come from?*
Flexpa says the records come from major payers, provider organizations and health information networks.

*Does a question have to be phrased differently for each of those?*
No. The records are normalized, meaning brought into a common form, so that the same questions work across sources.

*Which tools does the connector provide?*
Its listing names 18:

- `fhir_read`
- `find_in_record`
- `get_allergies`
- `get_care_team`
- `get_claims`
- `get_coverage`
- `get_document_content`
- `get_documents`
- `get_financial_summary`
- `get_health_summary`
- `get_immunizations`
- `get_labs`
- `get_medications`
- `get_patient`
- `get_problems`
- `get_procedures`
- `get_visits`
- `get_vitalsigns`

*Can it change a record?*
According to the listing, Flexpa never writes to the user's record. The user is also free to revoke access at any time.

*Can it be used to make clinical decisions?*
It cannot, by Flexpa's own statement. The company says the connector is not a clinical decision-making tool and that it does not provide medical advice. Tools such as `get_labs` and `get_medications` are offered within that limit, as part of a connector for reviewing one's own records.